A "Contribution" in the Claude for Financial Advisors Contributor License Agreement (CLA), v2.2, is any original work of authorship that the Contributor intentionally submits to Anthropic. Modifications or additions to an existing work are included. The submission must be for inclusion in, or documentation of, any of the products owned or managed by Anthropic, which the agreement calls the "Work."